BoldTrail BackOffice, a real estate plugin in the Claude marketplace, lists tools for creating and deleting records. For transactions these include `create_transaction`, `create_incoming_transaction` and `delete_transaction`. Buyer offers have `create_buyer_offer` and `delete_buyer_offer`, contacts have `create_contact` and `delete_contact`, and users have `create_user`. All eight names appear in the tool list on the plugin's claude.com page.